**`redirectHost` for browser sign-in**

`redirectHost` was added in Claude Desktop v2.110.0 (2026-09-15) for third-party (3P) deployments. It appeared in three places: `bootstrapOidc`, `inferenceGatewayOidc` (interactive gateway sign-in), and `inferenceVertexWorkforceOidc` (Vertex workforce sign-in). The option let organizations complete browser sign-in when their identity provider only accepts `localhost` in a registered redirect URI. The default host remained `127.0.0.1`.